A recruiter wants Claude to answer scheduling questions in a Slack channel using her own calendar. On some days she would like to read each answer before her team sees it, and on others she would prefer not to approve every message by hand.

Claude Tag (beta) leaves this choice to her. Under the personal connectors feature that Anthropic announced on September 24, 2026, the user whose connectors are used chooses how results are checked, and there are two options. In the first, she reviews each response before it posts. In the second, she lets auto mode post the response. Auto mode has a sensitive-content check, and anything that check flags is held for her to review instead of being posted. Either choice matters because anything Claude posts is visible to everyone in the channel.